**If I swap Claude Sonnet 5 for Claude Sonnet 5.5, do I have to redo my input and output rates?**

No. Claude Sonnet 5.5 charges the same as Claude Sonnet 5 for everything except cache reads, the tokens of a prompt served from the prompt cache. Those cost half as much on Sonnet 5.5, so that is the one rate to update.

You may meet two cache-read figures for Sonnet 5.5. The launch price was $0.20 USD per million tokens. Anthropic's SWE-bench Pro caching factors also price Sonnet 5.5 cache reads at $0.10 USD per million tokens, and the choice shifts the result: at `high` effort, running uncached would have cost 3.1 times as much against the $0.10 rate and 2.8 times as much against the $0.20 rate.